Supplying context and steering a conversation are both open to anyone using Claude, yet neither alters a model's overall knowledge base or its capabilities, which are fixed. The knowledge, reasoning and judgment applied to a task come from the model itself. A person who needs a different level of that capability gets it through model selection, by choosing another of Claude's four models: Fable, Opus, Sonnet or Haiku.